Seventeen nullable properties in one request's strict schemas are one too many for Claude Fable 5.2 or any other model at version 5.5 or lower, and also for Claude Mythos Preview. A property that accepts `null` alongside another type is a union, whether written as a type array such as `"type": ["string", "null"]` or with `anyOf`, and unions drive compilation cost up exponentially. Structured outputs names the relevant cap "parameters with union types" and sets it at 16, totaled over all of the request's strict schemas, not counted schema by schema.